# Timeline: output and user input that arrive at awkward moments

A data agent on `claude-opus-5-6` uses async tools on the Claude Messages API. Its `migrate_table` call was answered with `status: "running"`, so later output goes out as late results, which are further `tool_result` blocks for the same call. The `wait` tool is declared in `tools`.

**0:00.** The request with the running result is sent.

**0:02.** The job reports its first batch while that request is in flight. The application buffers it. Claude has to respond between two results for one call, and a second `user` message wouldn't count as a gap, since the API merges consecutive ones.

**0:05.** Another batch report joins the buffer.

**0:06.** Claude responds by calling `read_schema`. The user has meanwhile typed a casual question. No wait call is there to answer, so the text that Anthropic recommends appending to a wait answer, which asks Claude to reply to the user, has no place to go. Claude's reply often doesn't reach the application in this state. The question isn't urgent, so it is kept until Claude calls only `wait` or ends its turn.

**0:07.** The next message answers `read_schema` and adds one block for the migration, because a message carries a single result per call. The outputs are joined by a line break under the newest `status`. They were never folded into the first running result.

```json
{
  "type": "tool_result",
  "tool_use_id": "toolu_03",
  "content": "Job 4: batch 1 copied.\nJob 4: batch 2 copied, still running.",
  "status": "running"
}
```

**0:12.** Claude calls only `wait`, and no `text` block precedes the call. Text written before `wait` doesn't always arrive in that form. The kept question can now be sent with the wait answer.